**Q: Anthropic Python SDK, single vault credential: do I pass the vault ID first, like in the URL?**

No. On the beta resource `client.beta.vaults.credentials`, methods for one credential take `credential_id` first, and `vault_id` is keyword-only. `retrieve` (GET), `update` (POST) and `delete` (DELETE) all use /v1/vaults/{vault_id}/credentials/{credential_id}. `archive` sends POST to that path plus /archive. Only `update` also accepts `**params`. `delete` returns a `BetaManagedAgentsDeletedCredential`, and the other three return a `BetaManagedAgentsCredential`.

```python
# client is your Anthropic Python SDK client
credentials = client.beta.vaults.credentials

credentials.retrieve(credential_id, vault_id=vault_id)
credentials.update(credential_id, vault_id=vault_id, **params)
credentials.archive(credential_id, vault_id=vault_id)
credentials.delete(credential_id, vault_id=vault_id)
```